Managed Agents permission policies govern which tool calls are allowed to run, and they reach three groups of tools: the agent toolset, MCP toolsets, and custom tools. The feature belongs to Claude Managed Agents, which is in beta. Custom tools need extra handling, since your application is the party that executes them. Before running a custom tool call, the application should look at that call's outcome under the policy.